`oncall-init`, the setup skill of Anthropic's claude-tag-oncall plugin, is built as a series of steps, and every step finishes at a check that is verified against the real artifact. This design determines what happens after an interruption: the run does not start over from the beginning, but resumes at the first step whose check does not pass.